**Must I restart the conversation after editing the advisor tool?**

*Forty turns in, with thinking blocks throughout, I changed the advisor config and now get 400s. I'd hate to start over.*

You can keep going. Editing or removing Claude's advisor tool (beta, Messages API) invalidates the thinking blocks already in the history, which can cause a 400 when the executor model runs the prefix check. Set `thinking.block_binding.prefix_mismatch_behavior` to `"drop_block"`, and the API drops those blocks. Include the setting on the request carrying the edit and on every request after it in that conversation. It's a beta setting with its own header, sent alongside the advisor's. In the Python SDK:

```python
betas=["advisor-tool-2026-03-01", "thinking-binding-controls-2026-08-01"]
```